A legal operations specialist has 600 of a target company's contracts sitting in Box and a request to compare them all. He wants to know what he will be asked before any work starts.

Step 0 of the tabular-review skill, in the corporate-legal plugin of Anthropic's claude-for-legal repository, has Claude confirm three things: the documents, the schema (which columns the table will have) and the output. For the documents, Claude asks where they are and how many there are. They can come from a VDR MCP, meaning a data room connection (Box, Datasite, iManage), or from a local folder, a Google Drive folder or a list of files. With more than 200 documents, Claude is told to warn that the review will take a while and to offer to start with a materiality-filtered subset. His 600 contracts cross that line.